**Supported Helm versions for the sandbox migration**

Helm, the tool that installs the `cma-server` and `cma-sandboxes` charts, has a version condition when self-hosted Claude Managed Agents sandboxes on GKE move from Agent Sandbox `v1alpha1` to `v1beta1`. Helm 3 qualifies, and so does Helm 4.1.1 or later. A Helm 4 release below 4.1.1 falls outside the requirement. Alongside a suitable Helm, whoever carries out the move must hold cluster administrator rights.